**How can an agent on `vertex` get what `web_fetch` would provide?**

On a self-hosted Claude Managed Agents server whose inference provider is `vertex`, agents get `web_search` but run without `web_fetch`. A team that needs to close this gap should pick a tool type that doesn't depend on which provider handles model calls. Every provider supports worker-run tools, MCP tools, and custom tools. Of those, the two to use for giving an agent web access are a custom tool and an MCP server. The same approach covers `bedrock`, where neither web tool is supported.